**Passing `RequestOptions` to `messages().create` in Java**

`com.anthropic.core.RequestOptions` carries a timeout for an individual request in the Anthropic Java SDK. Build it with a `java.time.Duration` and hand it to the method as the second argument, after the request parameters. Below, `client` is an `AnthropicClient`, `params` is a `MessageCreateParams`, and this Claude API call is limited to 30 seconds:

```java
import com.anthropic.core.RequestOptions;
import com.anthropic.models.messages.Message;
import java.time.Duration;

Message message = client
    .messages()
    .create(params, RequestOptions.builder()
        .timeout(Duration.ofSeconds(30))
        .build());
```